Resending everything in a fresh thread is the right response to three errors that a continue request (one carrying only new messages) can return on a message thread, the Claude Messages API beta `message-threads-2026-08-12` for briefly stored conversations. Two of them, `thread_already_continued` and `thread_continue_in_flight`, lead to that replay in every case. The third depends on context: if the previous reply was itself produced by a replay, stop threading this conversation instead of replaying again. Otherwise replay as usual. That third code is `thread_not_found`.